Can new system instructions be added after a Claude conversation has started on Amazon Bedrock (`bedrock-runtime`)? They can with InvokeModel on select models, and the feature is called mid-conversation system messages. The answer is no for Claude Sonnet 5, where the feature is unavailable. A developer on Claude Sonnet 5, or on any other unsupported model, can use the request's top-level `system` field instead or move the application to a supported model.